`sandbox.excludedCommands`, the Claude Code list of commands to run outside the Bash sandbox, takes entries in the same syntax as the content of a `Bash(...)` permission rule. An entry can be an exact command, a prefix such as `docker *`, or a wildcard pattern. A pattern with no wildcard is an exact match, so the entry `docker` matches only `docker` with no arguments. This entry is a prefix:

```json
{
  "sandbox": {
    "excludedCommands": ["docker *"]
  }
}
```